**Test users** is the list, on the **Settings** tab of a Sign in with Claude OAuth app in the Claude Console, that names who can sign in while the app is in testing. It holds up to 10 people. The person who created the app is already a test user, and you add others by the email address of their Claude account. Sign in with Claude is in beta.